**Q: Why does the MCP Inspector refuse `HOST=0.0.0.0` but happily accept my machine's own IP address? Both expose it.**

They expose it differently. `0.0.0.0` is a wildcard address that opens every network interface at once, and that is the shape DNS-rebinding attacks target. A specific address is one deliberate exposure, so the MCP Inspector binds it without asking for any opt-in.

The refusal covers all wildcard forms: `0.0.0.0`, the IPv6 `::`, and every equivalent spelling of them, so rewriting the address won't get around it. If you really need all interfaces, set `DANGEROUSLY_BIND_ALL_INTERFACES=true`. Leave authentication on when you do.